You cleared every beta name from your SDK calls, yet Claude Files API responses still arrive in the old beta format. The likely cause is the namespace. Earlier SDK releases attach the `files-api-2025-04-14` header to anything called through the beta namespace, and only newer releases stop doing so. The fix is to call the stable namespace:

| SDK | Replace | With |
| --- | --- | --- |
| Python, TypeScript, Ruby | `client.beta.files` | `client.files` |
| C#, Go | `client.Beta.Files` | `client.Files` |
| Java, Rust | `client.beta().files()` | `client.files()` |
| PHP | `$client->beta->files` | `$client->files` |